**I always assumed the prompt cache only looks at my text: tools, system prompt, messages. Request settings like effort are separate, right?**

That assumption fails for thinking on the Claude API. The thinking settings and the effort level are part of the prompt, so changing them changes what's cached, even when every character of your text is identical.

How much you lose varies. A new `thinking.type` or `budget_tokens` misses the cached messages and, depending on the model, can miss the tools and system prompt too. A new top-level effort can miss the messages on any model. Rather than track each case, plan as if any change to the thinking type, the budget or the top-level effort invalidates the whole cache. The `display` setting is an exception: changing it keeps the cache.